**Q: Our company has its own rules for NDAs. How does the triage-nda skill find them, and what should they cover?**

The skill, part of the Legal plugin in Anthropic's anthropics/knowledge-work-plugins repository, tells Claude to look for NDA screening criteria in local settings, for example a file named `legal.local.md`. It calls these criteria the NDA playbook. The playbook should define five things: mutual versus unilateral requirements, acceptable term lengths, required carveouts (the exceptions to confidentiality that an NDA must contain), prohibited provisions, and organization-specific requirements. Loading the playbook is the second step of the skill's workflow, after accepting the NDA and before the screen itself.